**Code review: a script that drives a Managed Agents session**

The script under review uses Anthropic's `ant` CLI against Claude Managed Agents (beta) and is meant to run unattended.

```sh
SID=$(ant beta:sessions create --agent "$AGENT_ID" --environment-id "$ENV_ID" --title "Task" --transform id -r)
ant beta:sessions:events send --session-id "$SID" \
  --event '{type: user.message, content: [{type: text, text: "Summarize X"}]}'
ant beta:sessions connect "$SID"
```

**Where does `AGENT_ID` come from?** The author says that the agent was a one-off, made with `ant beta:agents create <<'YAML'` and a YAML body on stdin. That is a valid route, and `ant beta:agents update --agent-id ... --version N` handles later edits. It bypasses `ant apply`, though, so the team has to store the ID itself.

**The last line does not fit a script.** Without `--web`, `connect` needs an interactive terminal. An unattended job should pair `ant beta:sessions:events stream` with `ant beta:sessions:events send`.

**Choose between listing and streaming.** If reading event text is enough, this call does it:

```sh
ant beta:sessions:events list --session-id "$SID" --transform 'content.0.text' -r --format json
```

If the script must watch live, appending a stream command at the end can miss early events. The stream has to be opened ahead of the `send`.

**Plan for approvals.** A tool call under `always_ask`, or `auto` with no determination, waits for an answer. A person can supply it through `connect`, which prompts **Allow tool call?** with Yes, No, or "No, and tell the agent why". The CLI then sends `user.tool_confirmation`, carrying any typed reason as `deny_message`.